The token request is the opening step of the Unity Lifecycle Workflow in the Zoom plugin's Video SDK skill, kept in the anthropics/knowledge-work-plugins repository. A Unity app asks its backend for a token first, and only afterward initializes the SDK wrapper and joins a session. The workflow's flowchart labels this node "Get token from backend", and its numbered operational sequence lists it as item 1, "Request token from backend."